Replies in a real-estate listing writer land all at once, though the developer is sure progressive text was switched on for this Claude Managed Agents session. The stream shows buffered events, such as the complete `agent.message`, with no `event_start` or `event_delta`, the two live preview events.

That symptom has two explanations. The first is that this connection did not opt in, since `event_deltas[]` applies per connection, not per session. Every stream that wants previews must pass it, as in the Python SDK:

```python
stream = client.beta.sessions.events.stream(
    session_id=session.id,
    event_deltas=["agent.message"],
)
```

The second is that the turn ran on a different thread, and a connection previews only the thread it is reading. Listing `GET /v1/sessions/{sid}/threads` shows which thread ran. Opening that thread's stream with `event_deltas[]` previews its text for model requests that start afterward.